`opportunity_sources.md` is a reference file in the grant-rfp-writer skill, part of Anthropic's Small Business plugin in the GitHub repository anthropics/knowledge-work-plugins. Its path is `small-business/skills/grant-rfp-writer/reference/opportunity_sources.md`. The file covers where opportunities live, including federal contracting systems and grant listings, and how to filter a daily feed down to the few postings worth reading.